Provider notification letters in Anthropic's Prior Authorization Review Skill can be built in either of two ways. A custom template matching the decision type takes priority and serves as the base for the letter. Without one, Claude is directed to produce a nicely formatted PDF from the placeholders that `notification-letter-templates.md` defines. To settle which path applies, the Decision & Notification subskill has Claude check for template files in `prior-auth-review-skill/assets/` before any letter is generated.